**Q: Checking before I export: instrument-data-to-allotrope lists XML for Empower and Chromeleon but CSV for ChemStation, correct? And what about electrophoresis?**

Correct. In the chromatography (HPLC, LC) category, the skill lists Waters Empower (`WATERS_EMPOWER`) and Thermo Fisher Chromeleon (`THERMO_FISHER_CHROMELEON`) with .xml files, and Agilent ChemStation (`AGILENT_CHEMSTATION`) with .csv files. For electrophoresis it names two instruments, both with .csv files: Agilent TapeStation (`AGILENT_TAPESTATION`) and PerkinElmer LabChip (`PERKIN_ELMER_LABCHIP`). The names in code font are values of the `Vendor` enum in the allotropy library, whose native parsers are the highest-fidelity tier of the skill's parsing approach. The skill itself is part of the Bio-Research plugin in Anthropic's knowledge-work-plugins repository.